**Decision Guide: Competitor Tracking with Bigdata.com in Claude**

Competitor tracking is one of the uses described in Bigdata.com's Claude marketplace listing. Under the line "Know their move before the press release," the listing says users can track competitors across news, filings and sentiment while the signal is still forming. The situations below point to the parts of Bigdata.com that fit each need.

**If you follow the same group of rivals over time,** look at the five watchlist tools. They are `bigdata_create_watchlist`, `bigdata_get_watchlist`, `bigdata_edit_watchlist`, `bigdata_delete_watchlist` and `bigdata_watchlist_search`.

**If you know a rival by name but not by ticker,** no separate step is needed. Bigdata.com's entity resolution, the matching of a name or ticker to what it refers to, maps names and tickers automatically, with no lookups.

**If you have material of your own about a competitor,** you can search it together with the public content. Bigdata.com lets users search their private documents alongside the public corpus, and those documents are cited the same way. The document tools on its list are `bigdata_upload_document`, `bigdata_list_documents` and `bigdata_fetch_document`.

**If none of these matches what you are after,** four more tools sit beside the document tools in the listing: `bigdata_list_tags`, `bigdata_list_connectors`, `bigdata_help` and `bigdata_mcp_instructions`.